**Q: I've written plenty of blocking tool loops. What shape does a client take if it talks to a Claude Managed Agents agent while a slow custom tool is running?**

With async tools turned on for the session (beta), the client does three things:

1. On the call's `agent.custom_tool_use` event, it launches the tool in the background, for example on a Python thread.
2. While the tool works, it sends the agent a `user.message` event.
3. Once the work finishes, it sends `user.custom_tool_result`, with `custom_tool_use_id` set to the call event's `id`.

Step 3 in the Python SDK:

```python
client.beta.sessions.events.send(
    session_id,
    events=[
        {
            "type": "user.custom_tool_result",
            "custom_tool_use_id": call_id,
            "content": [{"type": "text", "text": text}],
            "is_error": is_error,
        },
    ],
)
```

Send a result on failure too, with `is_error` true, since a call remains open until it has one.